**`/reload-plugins` and hook errors in Claude Code 2.1.98**

`/reload-plugins`, a Claude Code slash command, was improved in version 2.1.98 so that it picks up skills provided by plugins without requiring a restart. The same version changed how hook errors appear in the transcript: they now include the first line of stderr, which lets users diagnose the failure themselves without `--debug`.